**Q: I'm prototyping an always-on agent and suspect a full outbox is overkill. Can a simple send tool do the job?**

Probably. Anthropic's "Building always-on agents" guide says most always-on agents can get by with a "send" tool that delivers the message directly to the user. A formal outbox, meaning a table of outgoing messages awaiting delivery, is only needed when you want to pace the agent's messages or allow it to recover from errors.

The guide also lists the three ways a run, one period of the agent's work, can end. The agent sends a message to the outbox, decides that nothing needs to be sent, or uses a deferred tool call to request permission or additional input.